**Mixing `$.state` and module variables in one pane**

A Claude Code mod's pane can depend on one value in reactive `$.state` and another in a plain module-level variable. Only the first kind redraws on its own. Changing the variable shows nothing new until the mod asks for a redraw. In the `hello-tabs` example, `count` lives in `$.state` while `tab` stays a variable, so the tab buttons go on calling the mod's `redraw` function, a wrapper around `$.ui.invalidate('ui.render')`. Written without the wrapper, such a JavaScript callback looks like this:

```javascript
onPress: () => {
  tab = 'two'
  $.ui.invalidate('ui.render')
}
```